On her first day at a logistics firm, Amara, who works with NVDA, opens the team's repository and starts Claude Code. She was told the project was already set up for her, but she hears this:

```text
Screen reader mode is off: project settings can't turn it on
```

The line means that the project asked for screen reader mode, Claude Code's plain, linear text interface, and nothing else turns it on. Claude Code ignores such requests in a project's `.claude/settings.json` and `.claude/settings.local.json`.

Amara has three ways to enable it herself:

- Start Claude Code with `claude --ax-screen-reader`.
- Set `CLAUDE_AX_SCREEN_READER` to `1` in her shell.
- Add `"axScreenReader": true` to her user settings file and restart Claude Code.

Once the mode is on, a confirmation such as `[Screen Reader Mode: on via settings]` appears at startup instead.